**Claude Code cloud sessions with Zero Data Retention or CMEK**

*Does Zero Data Retention only block the `/web-setup` command? I figured the browser at claude.ai/code would still work. Same question for customer-managed keys.*

The browser isn't a workaround. An organization with Zero Data Retention enabled can't use `/web-setup`, the Claude Code CLI command that connects GitHub from the terminal, and it can't use other cloud session features either. A cloud session is Claude Code running on cloud infrastructure rather than on your own machine.

Customer-managed encryption keys (CMEK) are also a blocker: organizations that use CMEK can't start cloud sessions. In both cases the restriction comes from how the organization is configured, not from the way you try to start the session.